An application security lead, Amara, has been burned by audits in which the author checked their own work and the totals included shaky items. Before trusting the Default Attack Surface Reduction stage of the attack-surface-analysis skill in the Claude Security plugin for Claude Code, she reads its completion checklist. Every proven candidate, meaning default-reachable code that default functionality doesn't use, must be classified on all four reachability axes: authentication, interaction, configuration gating and protocol session state depth. Every reported candidate and every gate claim must also be confirmed by a clean agent. That agent receives the claim and its coordinates, plus the gate patch and regression.patch for a gate's zero-behavior-change claim, but never the original trace or notes. Refuted and unresolved items are recorded separately and excluded from all counts.